**Q: We run an agent on the TypeScript Agent SDK and want to log refusals. How can we tell whether a refused turn got a second try on another model?**

The SDK emits one of two messages when the model ends the stream with a refusal. Both have `type: "system"`, so the `subtype` separates them.

`SDKModelRefusalFallbackMessage`, with `subtype: "model_refusal_fallback"`, means the turn is retried on a fallback model. It carries `original_model` and `fallback_model`, and requires Agent SDK v0.3.170 or later.

`SDKModelRefusalNoFallbackMessage`, with `subtype: "model_refusal_no_fallback"`, means no retry runs, for example because no fallback model is configured. It carries `original_model` and requires v0.3.193 or later.

```typescript
function logRefusal(message: SDKMessage) {
  if (message.type !== "system") return;
  if (message.subtype === "model_refusal_fallback") {
    console.log(message.original_model, message.fallback_model);
  } else if (message.subtype === "model_refusal_no_fallback") {
    console.log(message.original_model);
  }
}
```